An entry in `purview_sensitivity_labels.labels` describes one Microsoft Purview sensitivity label that Anthropic found on an uploaded file. In the Compliance API (labels are in beta for Claude Enterprise organizations), an entry looks like this:

```json
{
  "label_id": "1e5447a7-0548-4856-b1af-4c253c3ad016",
  "entra_tenant_id": "f44a5b26-9898-45b5-9cf1-e62a1a758d3c",
  "set_at": "2026-09-30T14:02:11Z",
  "has_protection": false
}
```

Each entry has `label_id`, which is the label's GUID. The other fields, such as `entra_tenant_id`, `set_at`, and `has_protection`, can be `null` or absent.